Jonas, a release engineer, scripts Claude Code to bump build tool versions across many repositories, denying anything that would need a human. Source edits he pre-approved succeed, but changes to `.bazelversion` and `gradle-wrapper.properties` fail.

Those are protected files, and `dontAsk` mode denies writes to them even with an allow rule in settings. Claude Code's protected tooling files include:

- Package managers: `.npmrc`, `.yarnrc`, `.yarnrc.yml`, `.pnp.cjs`, `.pnp.js`, `.pnp.loader.mjs`, `.pnp.data.json`, `.pnpmfile.cjs`, `bunfig.toml`, `.bunfig.toml`
- Builds: `.bazelrc`, `.bazelversion`, `.bazeliskrc`, `gradle-wrapper.properties`, `maven-wrapper.properties`
- Hooks: `.pre-commit-config.yaml`, `lefthook.yml`, `lefthook.yaml`, `.lefthook.yml`, `.lefthook.yaml`
- Other tools: `.ripgreprc`, `pyrightconfig.json`

Jonas can run those bumps in `acceptEdits`, which prompts him, or in `auto`, where the classifier model decides.